A proposal coordinator at a Zoom reseller has a PDF that belongs with a customer's quote. He also wants to see what else is attached to that quote and pull down one of those documents. The Platform tag of the Zoom Commerce API, listed in the partner-built Zoom plugin in the GitHub repository anthropics/knowledge-work-plugins, handles files for quotes and deal registrations:

```
POST /commerce/file
GET  /commerce/files/{associatedReferenceId}/details
GET  /commerce/files/{documentReferenceId}
```

`uploadFile` uploads an attachment PDF file in the context of a deal registration or quote. `allFileDetails` gets details of all files associated with a quote or deal registration, and its path takes `{associatedReferenceId}`. The third call downloads a file associated with a quote or deal registration, and its path takes `{documentReferenceId}` instead. The base URL for all three is `https://api.zoom.us/v2`.